**Are Claude's replies alone enough to restart a tool conversation?**

*To keep things small, I want to store only the assistant messages from the streaming Python tool runner and feed them into a fresh runner after a failure. Any problem?*

Yes: the Claude API rejects that history. A continued tool-use turn has two halves. One is the assistant message containing `tool_use`, and the other is the user turn containing the matching `tool_result`. A history that lacks the second half is refused.

When you mirror messages from `client.beta.messages.tool_runner(...)` (beta, Python SDK), append the assistant turn from `stream.get_final_message()` first. If its `stop_reason` is `tool_use` or `pause_turn`, also append `runner.generate_tool_call_response()` whenever it is not `None`. A paused turn has no tool result, so nothing follows it. Skip that call for other stop reasons, because it executes the tools.